**Q: My QuickDesign testimonial video keeps the same shot in every segment. I'm guessing that's deliberate?**

Yes, it is the default. Rule 10 of the QuickDesign CLI skill (`quickdesign` in anthropics/claude-plugins-community) says the camera stays put unless the user explicitly asks for a change of angle or framing. The skill's reasoning is that documentary-style UGC, meaning creator-style formats such as a street interview, kitchen demo, founder POV, customer testimonial or vlog, reads as one continuous camera point. Claude therefore keeps the same framing (a mid-shot at eye level, for example), the same distance and the avatar in roughly the same position across segments. What changes between segments is the avatar's hand position, gaze or expression.